**Our customer's security engineer wants to scope their AWS KMS key down to the one workspace we'll create for them. Seems sensible. Any objection?**

Yes. An AWS KMS key that a customer creates for Enterprise Frontier Safeguards (EFS) on Claude Platform must not be limited to specific workspaces. The policy names your organization and the customer's user profile instead. They follow the AWS KMS guide for customer-managed keys, but swap its `StringEquals` block for this one:

```json
"StringEquals": {
  "kms:EncryptionContext:anthropic:org_uuid": ["<ORGANIZATION_UUID>"],
  "kms:EncryptionContext:anthropic:user_profile_id": ["<USER_PROFILE_ID>"]
}
```

`<ORGANIZATION_UUID>` stands for the UUID of your organization that carries customer traffic, with no `org_` prefix, and `<USER_PROFILE_ID>` stands for the customer's user profile ID. You fill in both before sending the instructions. After creating the key, the customer sends you its ARN.